**Saved instructions present for one member and absent for another**

Missing saved instructions for certain members can be the result of a deliberate Claude Platform change. On January 5, 2027, an endpoint started to withhold some members' saved instructions, so an absent value from it does not show that the member saved nothing. The endpoint in question was the user preferences endpoint of the Compliance API, in beta at the time.